**What an early MCP tool result should say**

The result of an MCP tool that returns early should tell Claude what work is left. This matters in the Claude app, where a call to a remote MCP server is limited to four minutes on the web and desktop and long jobs span several calls. An `install_on_tablets` tool, which installs new software on 12 tablets, could return: "Three of 12 tablets have the new version. Call this tool again to continue."